Extracted numbers need a record of where they came from and what qualifies them. That record includes when the 10-K was filed, when the fiscal year ends, which one-time items or adjustments were noted, how non-GAAP figures differ from GAAP, how revenue divides by product or geography where such a split exists, and what limits the data's quality. The initiating-coverage skill in anthropics/financial-services puts all of this on the "Notes" sheet during Task 2.